**Where does the workflow script that an agent writes actually execute on self-hosted Claude Managed Agents? In a sandbox?**

It executes inside your server's own process, and it is the only agent-written code that runs there. The script belongs to dynamic workflows (beta), where an agent writes code that starts many agents and combines their results.

The isolation comes from an interpreter, which blocks the script from reaching files, the network, other programs, environment variables, credentials, and other sessions. No sandbox surrounds that interpreter. If your organization doesn't allow agent-written code to run outside a sandbox, this is a reason to adjust the feature, which is on by default and can be turned off.